A bookkeeper who serves several small contractors wants to read exactly how an assistant checks timecards before her clients rely on it. The payroll-prep skill in Anthropic's small-business plugin keeps that detail in five reference files. She would start with `reference/anomaly_rules.md`, which holds every check, its threshold and how it is worded. The Gusto pull, spreadsheet upload, and roster and period setup are in `reference/timesheet_intake.md`. The layout of the run sheet and its totals block are in `reference/run_sheet_format.md`. Closest to her own work is `reference/books_sync.md`, which covers journal entry structure and job-cost allocation. The fifth file, `reference/gotchas.md`, lists the mistakes that shortchange a person or double-pay a period. The skill itself lives at `small-business/skills/payroll-prep/SKILL.md` in the anthropics/knowledge-work-plugins repository on GitHub.